**Questions a finance reviewer asks about batch spending on Fable, Mythos and Opus**

*Does batching discount only the prompts we send?*
No. The Message Batches API, which processes Messages requests asynchronously, bills all usage at 50 percent of the standard Claude API prices. Input and output tokens both get the reduction.

*What unit are the rates in?*
Rates are per MTok, short for million tokens. A rate of $5 / MTok charges $5 for each million tokens.

*What would the Fable models cost us?*
Claude Fable 5.2 runs at $4 / MTok for batch input and $20 / MTok for batch output. Claude Fable 5.1 and Claude Fable 5 are a step higher, at $5 / MTok in and $25 / MTok out.

*Do the Mythos models follow the same rates?*
They match Fable version by version. Claude Mythos 5.2 is $4 in and $20 out per MTok, and Claude Mythos 5.1 and Claude Mythos 5 are $5 in and $25 out. All three have limited availability.

*Can engineering simply switch to Mythos, then?*
Only if the organization has been verified through one of Anthropic's verification programs, for example the Cyber Verification Program. Access is requested by applying to the program that covers the organization's use case.

*How far below Fable does Opus sit?*
Claude Opus 5.6 and Claude Opus 5.5 cost $2 / MTok for input and $10 / MTok for output in a batch, half the Claude Fable 5.2 rates. Claude Opus 5, Opus 4.8, Opus 4.7, Opus 4.6 and Opus 4.5 cost $2.50 and $12.50, half the Claude Fable 5.1 rates.